**Tool calls: a behavior difference with no error attached**

Tool calls on Claude Opus 5.6 more often combine server tools and client tools within one response than they do on Claude Opus 5.5. This is a difference in behavior, not a breaking change, so it can affect an application while the API reports nothing wrong. Applications that use both kinds of tool should check their tool loop as part of the migration.